**We keep tight change control, and I don't want software on our SSH hosts changing between our release windows. Can the offline Claude Desktop on 3P give us that?**

Set `disableAutoUpdates` to `true`, the setting that turns off Claude Desktop's automatic updates. With it set in Claude Desktop on third-party (3P) installed from the offline installer, the two programs that Claude Desktop puts on SSH hosts, the remote server and the Claude Code engine, change only when you, the administrator, distribute a new installer. This follows from how versions are tied together: the Claude Desktop version determines the version of both programs. The offline installer includes the programs for Linux hosts only, not for macOS or Windows hosts.